Every turn of a chat against the stateless Claude Messages API repeats the same four steps: record what the user said, request a reply with the whole history, record that reply, and hand the text back. In the Anthropic Python SDK the request is `client.messages.create`, given the model, system prompt, accumulated list and a `max_tokens` of 16000 by default. The user-written `ConversationManager` class bundles these steps into its `send` method.

```python
class ConversationManager:
    def __init__(self, client, model, system=None):
        self.client = client
        self.model = model
        self.system = system
        self.messages = []

    def send(self, user_message: str, **kwargs) -> str:
        self.messages.append({"role": "user", "content": user_message})
        response = self.client.messages.create(
            model=self.model,
            max_tokens=kwargs.get("max_tokens", 16000),
            system=self.system,
            messages=self.messages,
            **kwargs
        )
        assistant_message = next(
            (b.text for b in response.content if b.type == "text"), ""
        )
        self.messages.append({"role": "assistant", "content": assistant_message})
        return assistant_message
```